"It feels sluggish" is the only bug report that Tendai has received about the Claude-powered order helper on a café's counter tablet. He has timed a few replies with his phone's stopwatch, but the numbers are too rough to show whether any fix helps.

He needs two things, a sound way to measure the delay and a list of ways to shorten it, and Claude Platform's Reduce Latency page provides both. Latency is the wait for a response. The page's location is easy to miss, since it sits under the `test-and-evaluate/strengthen-guardrails` path:

```
https://platform.claude.com/docs/en/test-and-evaluate/strengthen-guardrails/reduce-latency.md
```

Tendai can take a baseline using the measurement approach that the page describes, try the reductions it lists, and measure again after each one to learn which of them made the tablet respond faster.